**Q: What transport, host and port does the Python demo server use in the Claude MCP tunnels quickstart?**

It uses the `streamable-http` transport, binds to `0.0.0.0`, listens on port 9000, and sets `stateless_http=True`. The server class is `MCPServer`, imported from `mcp.server`, and the instance is named `hello-server`. One tool, `hello`, is registered with the `@mcp.tool()` decorator. This is the whole `hello_server.py` that the quickstart for MCP tunnels on Claude Platform (research preview) places behind the tunnel:

```python
from mcp.server import MCPServer

mcp = MCPServer("hello-server")


@mcp.tool()
def hello(name: str = "world") -> str:
    """Say hello to someone."""
    return f"Hello, {name}!"


if __name__ == "__main__":
    mcp.run(transport="streamable-http", host="0.0.0.0", port=9000, stateless_http=True)
```